**Q: I keep pasting the same instructions into Claude every week. What does it take to turn that into an Agent Skill?**

An Agent Skill is a folder of instructions, scripts and resources built around a SKILL.md file, which an agent loads on demand. Anthropic's article "Building agents with Agent Skills" breaks creation into five steps:

1. Identify a task you repeat. Your weekly instructions already qualify.
2. Write the SKILL.md file, with a name, a description of what the skill does and when to use it, and step-by-step instructions.
3. Add the scripts and reference files that the instructions point to.
4. Install the skill where your agent can find it.
5. Test it on real tasks.

Writing comes before installing, and testing on actual work comes last.